**WG consensus in the MCP Filesystems Working Group**

WG consensus is the authority level that the Model Context Protocol (MCP) Filesystems Working Group uses for technical design within its scope. "WG" stands for Working Group. The Leads act autonomously on matters such as scheduling and proposal prioritization, but in-scope technical design is not among those autonomous decisions. The group's scope covers resource operations such as scoped listing, server-side search, writes and typed errors.